**Getting a 409 when updating Claude's IP allowlist. Retry the same request?**

No, rebuild it. In the beta IP allowlist Admin API, a 409 comes back when two things are true: the `ip_ranges_version` you sent doesn't match the stored list anymore, and your request would alter that list. Nothing from the request is saved.

Fetch the list again, reapply your edit to the fresh ranges, and send that result with the fresh version. In the Python SDK, removing one range looks like this:

```python
client = anthropic.Anthropic()

latest = client.beta.organization.ip_allowlist.retrieve()

client.beta.organization.ip_allowlist.update(
    ip_ranges=[r for r in latest.ip_ranges if r != "203.0.113.0/24"],
    ip_ranges_version=latest.ip_ranges_version,
)
```